Renters who ask a self-storage company's chat for a price see the backend function's bare output, "89.00", because the developer displays it directly. The conversation history already contains Claude's `tool_use` turn and a user message with the matching `tool_result` block. One step of client-side tool use is missing: a second request.

Anthropic's customer support chatbot example calls `messages.create` again in Python with the updated history and the same `system` and `tools`:

```python
follow_up = client.messages.create(
    model="claude-opus-5-6",
    system=IDENTITY,
    max_tokens=2048,
    messages=messages,
    tools=TOOLS,
)
text = next((b.text for b in follow_up.content if b.type == "text"), None)
if text is None:
    raise Exception("An error occurred: Unexpected response type")
messages.append({"role": "assistant", "content": text})
```

Here `client` is `Anthropic()`, `IDENTITY` is the identity prompt and `TOOLS` is the list of tool definitions. The follow-up's text is what the renter sees, and it is also stored as an assistant message.